A **Beta** badge on an MCP tunnel's page in claude.ai marks it as a research preview tunnel. Two other signs identify one: the label **Beta token**, or the absence of a **Connect tokens** section. Any one of the three is enough. For such a tunnel, read the guidance on upgrading from research preview before following the Claude Enterprise expiry and renewal procedures. A leaked credential is the exception and is handled before anything else.